**What happens when input overflows the context window**

Sending Claude Sonnet 5.5 (`claude-sonnet-5-5`) more input than its context window holds makes the Messages API request fail instead of returning an answer. A Claude Cookbook demonstration repeated the phrase "This is sample text. " 300000 times to force this outcome. The resulting message reported the prompt's token count next to the allowed maximum, under error code 400 and the error type `invalid_request_error`:

```
prompt is too long: 1800065 tokens > 1000000 maximum
```